**New to this. If I add an OpenTelemetry destination for the Claude API today and a teammate creates a workspace next month, will that workspace's traces show up?**

That depends on the **Workspaces** option you pick for the destination, the saved endpoint that receives spans:

- **All** covers every workspace in the organization. The Default Workspace and workspaces created later are included.
- **Selected** covers just the workspaces you pick.
- **All except** behaves like **All**, minus the workspaces you pick.

So your teammate's workspace is covered under **All** or **All except**, while under **Selected** someone has to add it. Coverage can overlap: the Claude API delivers spans to each enabled destination covering the workspace where the request or session runs.